A freelance cloud contractor has been booked for one afternoon to make the encryption key for a wedding-planning app that runs on Claude. The app's founder wants everything ready when the contractor logs in.

To create a Google Cloud KMS key for Claude's customer-managed encryption keys (CMEK), the contractor needs three things:

- **Permissions.** `roles/cloudkms.admin` or an equivalent that allows creating key rings and keys and setting IAM policy on them.
- **The API.** The Cloud KMS API must be turned on in Google Cloud.
- **The Anthropic organization ID.** This is the UUID without its `org_` prefix, and it goes, in lowercase, into the key's label `anthropic-org-<ORGANIZATION_UUID>`.

The ID comes from the Claude side, so the founder copies it from the Organization page in the Claude Console settings, or from **Organization and access** under **Organization settings** in claude.ai, and sends it ahead.